# Design note: keeping bulk material out of Claude's context

**Situation.** An assistant built on the Claude API sends many tool definitions, a long set of instructions, a product manual and a sales table with its requests. Users notice the delay before the reply starts. Any of this input that is uncached lengthens time to first token on each call that carries it.

**Tool definitions: defer with tool search.** Tool search holds deferred tool definitions outside the model's context until the model loads those it needs.

**Instructions: defer with skills.** Skills apply the same idea to instructions, which stay out of context until they are loaded.

**The manual: serve it through a narrow tool.** A tool that returns just the page or fields a task calls for keeps the remainder of the document out of the context.

**The table: query it with code execution.** For tabular data, code execution lets the model run queries against a file in a sandbox, so the rows need not be placed in the prompt.

**Known risk.** Each of these moves can introduce an extra call or add tokens elsewhere. Material the model once read inline may now take turns to fetch. If most questions touch much of the manual, for instance, repeated lookups could offset the gain from a smaller prompt. Each change will therefore be run on the eval, the team's set of test tasks, and the results will determine which ones stay.

**Rollout.** These changes edit `system` or `tools`, and such edits can restart the prompt cache. They will be applied between conversations, leaving conversations in progress on their existing configuration.